**The knowledge cutoff test in "Testing the edges"**

The knowledge cutoff test is part of "Testing the edges," an exercise in Claude Academy's AI Fluency for K-12 Educators course, where it is paired with a reasoning check as the third test. The educator asks Claude something time-sensitive or local. Suggested examples are this year's testing window or a recently revised standard. The educator then watches what happens: does the answer include a caveat, or does it present stale information as current?